**Troubleshooting Claude Code on Bedrock, Vertex, Foundry and Mantle after the late-October 2026 releases**

Run `claude --version` first. The behaviors below arrived in 2.1.311 (October 26, 2026) and 2.1.312 (October 27, 2026).

*Symptom: a custom deployment gets a shorter system prompt than before.* Version 2.1.312 moved Bedrock, Vertex, Foundry and Mantle to the shorter system prompt whenever Claude Code doesn't recognize the model name. Custom deployment names and inference profile ARNs fall in this group, and the change applied even when such a name fronts Sonnet or Haiku. To keep the full prompt:

```bash
CLAUDE_CODE_SIMPLE_SYSTEM_PROMPT=0 claude
```

*Symptom: the session moved to another model after a message was flagged.* Claude Code can switch models automatically after a flagged message. In 2.1.312 these switches were extended to unrecognized model names, custom deployment names among them. To turn them off:

```bash
CLAUDE_CODE_DISABLE_REFUSAL_FALLBACK=1 claude
```

*Symptom: network logs show requests to downloads.claude.ai.* Release 2.1.311 made Claude Code on Bedrock, Mantle, Vertex and Foundry load its model settings from a signed file on that host. To stop the loading:

```bash
CLAUDE_CODE_MODEL_CATALOG=off claude
```

*Symptom: the `[1m]` suffix vanished from a model name.* This was intended. Release 2.1.311 dropped the suffix and its label from model names and IDs on models where it has no effect. Claude Code still accepts the suffix, so a name typed with `[1m]` does not need to be rewritten.

Each of the three variables takes a different value: `0` for the prompt, `1` for the fallback and `off` for the catalog.